**What will Claude do next once I've flagged a failed tool run?**

*Writing tests for an agent on `claude-opus-5-6` via the Claude API. I mock a network failure and return `is_error: true`. Which response should my test expect?*

Cover two outcomes. After a `tool_result` with `is_error: true` for a tool that broke during execution, Claude (here `claude-opus-5-6`) can issue a fresh `tool_use` block to try the tool again, or it can explain the problem to the user. An explanation might read: "I'm sorry, I was unable to retrieve the current weather because the weather service API is not available. Please try again later."

The retry branch needs a third test. Since another call is possible after an error, your loop should cap the number of retries that it allows, so check that the cap holds when the mock keeps failing.